# Forced Order and Habitual Order in a Course Syllabus

A teacher who knows every topic in a course can still struggle to say why the weeks fall in the order they do. Some weeks sit where they are because later material depends on them. Others sit there because the teacher or the textbook once put them there. On a plain list of weeks, the two kinds look identical.

Claude can separate them. When a teacher attaches a syllabus in a Claude chat and asks about the order of topics, Claude's answer includes a dependency graph, drawn in the chat itself. A dependency graph is a map of which topics must be learned before which others. It marks the weeks that real prerequisites hold in place and the weeks that are free to move, so the room for rearranging becomes visible.

In Claude Academy's example, an Intro to Macroeconomics course, Claude arranges the weeks by tier and draws arrows between topics such as Supply & demand, GDP & national income, Aggregate demand, Aggregate supply and AD-AS equilibrium. Every week carries one of three tags: locked, moderate or flexible. Locked weeks appear in one color and movable weeks in another.

These tags are Claude's reading of the dependencies, built from standard textbook orderings and prerequisite logic. They do not come from knowledge of how one particular teacher runs the class. A week tagged flexible can still carry a hidden dependency, for example a concept the teacher builds on in discussion or a problem set that assumes it. The teacher should compare the tags with their own understanding before reordering anything. Where the teacher would tag a week differently, course-specific knowledge beats Claude's generic read.